**Q: People describe Claude Fable 5 as an agent and coding upgrade. Any gain over Claude Opus 4.8 for plain business work?**

There is. Enterprise workflows are among the areas where Claude Fable 5 improves on Claude Opus 4.8, and the work in question is financial analysis, spreadsheets, slides, and documents.

The improvement shows up in three behaviors. Claude Fable 5 follows the instructions it is given, it stays within the scope of the request, and it produces professional-grade output. For someone requesting a slide deck or a spreadsheet, scope is the practical one to check in a trial: compare what you asked for with what came back from each model on the same brief.